Comparing repositories by Claude Code Review activity takes per-repo numbers: how many pull requests were reviewed, how many comments were resolved, how many review runs took place, and roughly what they cost. All of these, plus a per-PR view, are in the "Repository breakdown" section at claude.ai/analytics/code-review. Keep in mind that its dollar figures are estimated at list price ahead of any discounts or credits and leave out any review not posted by Claude on a pull request.